A key that is younger than the backup disappears when that backup is restored in self-hosted Claude Managed Agents. If you gave such an environment key to workers that you start yourself, the restored database has no record of the credential that they authenticate with, and they need a replacement. Go to the top directory of the old release's archive, substitute the environment's ID for `<env-id>`, and issue one with `cma-server-admin mint-key`:

```bash
echo "$ANTHROPIC_API_KEY" | ./cma-server-admin mint-key \
  -base-url http://127.0.0.1:8400 -env <env-id> -key-file -
```